**Claude thinking, defined**

"Thinking" names the Claude capability of working a problem out before replying, much as a person fills scratch paper before writing a final answer. On supported models such as Claude Opus 5.6, Claude judges for itself how much of this work a given request needs, and it keeps the work separate from the answer it delivers. The largest gains come on tasks made of several steps. Debugging, analysis and agent work are typical examples.